**I assumed Anthropic wrote its own catalog of weakness names for the Claude Security plugin in Claude Code. Is that where the CWE data comes from?**

No. The CWE data in the Claude Security plugin is derived from the Common Weakness Enumeration catalog, Version 4.20, which The MITRE Corporation publishes at https://cwe.mitre.org/. That data covers the entries of the CWE-1003 view, "Weaknesses for Simplified Mapping of Published Vulnerabilities", and their titles. The plugin uses it under the CWE Terms of Use, found at https://cwe.mitre.org/about/termsofuse.html, and reproduces the license text in its third-party notices file, `plugins/claude-security/NOTICE.md`, as those terms require.